The header set for a cURL call to the Admin API for customer-owned storage on Amazon S3, part of the Enterprise Frontier Safeguards beta, has three lines:

```
anthropic-version: 2026-10-21
anthropic-beta: efs-2026-10-01
authorization: Bearer $ANTHROPIC_AUTH_TOKEN
```

`$ANTHROPIC_AUTH_TOKEN` holds an access token with the `org:admin` scope, from an account that has the admin role. Such a token is short-lived, so a request that comes back with a 401 error means that you should get a new one.